**Worked example: SQL queries with a generator and an evaluator**

Suppose a team wants an AI agent to produce SQL queries. The guidance in Anthropic's article "Common workflow patterns for AI agents—and when to use them" (March 5, 2026) applies as follows.

The team begins by running the task as a single agent call, which Anthropic recommends before choosing any pattern. If those queries meet the quality bar, no workflow is needed. In this example they fall short on quality, and the place where they fall short points the team to a pattern.

The team picks an evaluator-optimizer workflow, a cycle between two agents. One agent generates a query, a second evaluates it against specific criteria, and the first refines it using that feedback. SQL is one of Anthropic's three examples for this pattern, with the evaluator checking for efficiency and security issues. In the other two, the evaluator checks API documentation for completeness, clarity and accuracy against the codebase, or assesses a customer email's tone and policy compliance.

The cycle ends when the query meets a quality threshold or reaches a maximum iteration count, so the team defines both before iterating. Anthropic warns that without these guardrails a loop can become expensive: the evaluator keeps finding minor issues, the generator keeps tweaking, and quality plateaus well before the iterations stop.

Later the team could nest one pattern inside another, since the patterns aren't mutually exclusive. Anthropic notes that an evaluator-optimizer workflow might use parallel evaluation, where multiple evaluators assess different quality dimensions simultaneously. Here that could mean one evaluator for efficiency and another for security. Anthropic's other nesting example is a sequential workflow that includes parallel processing at certain stages before moving to the next step.